**Q: Was there a nonprofit offering from Anthropic before the October 2026 plugin? What did it include?**

There was. Anthropic launched Claude for Nonprofits the December before it announced the Claude for Nonprofits plugin on October 26, 2026. That original launch had three parts. Nonprofits got discounts of up to 75%. They also got connectors for Blackbaud, Candid, and Benevity. The third piece was a free AI Fluency course, which Anthropic built with GivingTuesday. The plugin, a set of skills and connectors developed with about 30 nonprofits, was a later addition to that program.